**What's the closest replacement for my thinking-off setup in Go?**

*Our Go service calls Claude Sonnet 5.5 with thinking turned off. We're moving to Claude Sonnet 5.6 and I'm not sure what to put in the request instead.*

Move to adaptive thinking at `low` effort. Claude Sonnet 5.6 can't run with thinking disabled, and it rejects the Claude Sonnet 5.5 off setting, `thinking: {"type": "between_tools"}`, with a 400 error. You have two ways to get adaptive thinking. The first is to leave the field out of the request; in the Go and C# SDKs it's named `Thinking`, and elsewhere `thinking`. The second is to ask for it explicitly:

```text
thinking: {"type": "adaptive"}
```

Set effort to `low` yourself, since Claude Sonnet 5.6 defaults to `medium`.